**Seeing who used Claude yesterday**

Priya manages software adoption at a logistics company. Every Monday her director asks which employees are using Claude, and she has been collecting answers through a survey that half the staff ignore.

The List User Activity endpoint of the Claude API replaces the survey with data. One call returns activity metrics for each user in the organization for a given day:

```
GET /v1/organizations/analytics/users
```

Results arrive sorted by email address, so Priya can line them up against her staff list. The endpoint uses cursor-based pagination: the response is split into pages, and a cursor in one response fetches the next page. Her company must be on a Claude Enterprise plan, and the API key that she uses needs the `read:analytics` scope.